`message.usage` reports the exact token usage of one Claude API request sent with the Anthropic TypeScript SDK. Here `message` is the response returned by `client.messages.create()`. The property is an object, and in the example below it shows a count of `input_tokens` and a count of `output_tokens`:

```typescript
const client = new Anthropic();

const message = await client.messages.create({
  max_tokens: 1024,
  messages: [{ role: "user", content: "Hello, Claude" }],
  model: "claude-opus-5-6"
});
console.log(message.usage);
// { input_tokens: 25, output_tokens: 13 }
```